**Always ask: two meanings in Claude Tag**

**Always ask** on a personal connector tool (a tool from a connector on a member's own claude.ai account) has two different effects in a Claude Tag Slack channel thread. When the member set it, Claude doesn't use the tool at all. When an Owner set it for the whole organization, Claude asks the member before each use, in a prompt only that member can see. The Owner's version of the setting was previously named **Needs approval**.